**Q: I want to try Outcomes in Claude Managed Agents but have no rubric and no idea where to start. Do I write criteria from scratch?**

Start from a good example instead. Outcomes, part of the Managed Agents beta, needs a rubric that tells the grader agent what "done" looks like and how to verify it. The Claude Cookbook Outcomes guide (May 3, 2026), whose example defaults to `claude-sonnet-5-5`, recommends three steps. Hand Claude a known-good example of the artifact, such as a strong research brief. Ask it to analyze what makes that example good. Then turn the analysis into rubric criteria. According to the guide, this approach reliably beats writing criteria from a blank page.